Prompt caching is both the opening step and a permanent fixture in cutting Claude API spend. It bills input that is already cached at the model's cache-read rate, a small fraction of the base input price, so text resent on each turn of an agentic task costs less. Output quality does not drop. For that reason caching is applied ahead of input hygiene, batch processing, effort changes, model choice and every other cost lever, and it remains enabled once those later levers are in place.